To reach Gmail, Google Calendar, or Microsoft 365 from Claude Code through Anthropic's hosted connectors (MCP servers added in claude.ai), connect the service at claude.ai/customize/connectors and use a claude.ai subscription login. If you already put the connector's URL into `.mcp.json` or added it with `claude mcp add`, remove that entry and connect on claude.ai, and the connector then appears on its own.

```bash
claude mcp remove <name>
```

Attempting to sign in through such a locally added entry fails with the message `is Anthropic-hosted and doesn't support local OAuth`.